The managing partner of a regional accounting firm notices that his staff spend most of the month on repetitive bookkeeping, which leaves few hours for advising clients. He asks what could shift that balance. One answer is the Intuit Accountant Suite connector, built for accounting and bookkeeping firms that work on QuickBooks client books. It brings two things into Claude: the books of the firm's clients and the firm's own permissions. According to the connector's listing in the Claude marketplace, the result is that "your firm gets routine work done faster and has more capacity for advisory." That benefit is the listing's own claim. The routine work it covers includes categorizing transactions, reconciling accounts to statements and closing the books, and the partner can add it from the marketplace page with "Add to Claude."